**Questions and Answers on Anthropic's "Building effective human-agent teams" (June 24, 2026)**

**What is the "Doer-Verifier" agent harness?**
It is a common name for assigning one agent to do a task and another to check the first agent's work. Anthropic's article says this division often helps, as it does with humans.

**What does building trust with agents look like at Anthropic?**
The article lists four practices. Humans review agent work manually at the start to vet quality, give feedback and design task verification checklists. The agent is told to use a "verifier" agent as part of the task. Agents are asked to review their own misses. Teams track which kinds of tasks each agent has earned autonomy on and expand scope per task type after repeated successes.

**How is human review kept manageable?**
Some people dedicate an agent solely to batching messages and elevating only the most important ones to humans. Others put guardrails on agents' daily volume of work, so that humans keep the skills that matter to them and the number of items to review remains sustainable.

**Has a proactive agent produced a measured result?**
The article gives one example. An internal tools team had the north star, or ambitious guiding goal, "make product onboarding more helpful." An agent recommended copy revisions to the onboarding flow's error messages on its own initiative, and onboarding success measurably increased the following week.

**What should a team ask itself when laying its foundation?**
Five questions are offered. Is the needed information and access public and broadly searchable? Can the roster of humans and agents be written down along with what each owns? Does every member have the right tools? Are there rubrics or tests for verifying key work products? Does the team have a clear north star that everyone can reference?